# How to continue a Slack thread in another channel with Claude Tag's `!fork`

In Claude Tag (Claude in Slack), the `!fork` command lets you continue a conversation in a new thread. It comes in two forms:

```text
@Claude !fork <prompt>
@Claude !fork #channel <prompt>
```

The first form keeps the new thread in the same channel. The second continues the conversation in the channel you name. These steps cover the second form.

1. **Open the thread you want to continue.** You send the command from inside it. Claude must already be taking part in that thread, and the thread must sit in a public channel.
2. **Check the destination.** It has to be a public channel, and you and Claude both need to be members.
3. **Add Claude if it's missing.** When Claude hasn't joined the destination yet, invite it there with `/invite @Claude` before you fork.
4. **Type the command and select the channel.** After `@Claude !fork`, type `#` and choose the destination from Slack's autocomplete list, so that it reaches Claude as a channel mention.
5. **Write the prompt.** This part is required in both forms. It kicks off the new thread, and Claude begins working on it there right away, so write the task you actually want started.

A finished command might look like this, with `#design` chosen from the autocomplete list:

```text
@Claude !fork #design summarize the layout question and list the options we raised
```

To branch off without leaving the channel, drop the channel mention and keep the prompt.